An ID check that could break later

Devon, a backend developer at a publishing firm, wrote a validator that rejects any skill identifier unless it begins with `skill_` and has the same length as `skill_01JAbcdefghijklmnopqrstuvw`. He also sized a database column to that exact length.

Both choices are fragile. The beta Get Skill endpoint of the Claude API, `GET /v1/skills/{skill_id}`, takes one path parameter, `skill_id`. It is a string and the unique identifier for the skill, and the format and length of these IDs may change over time. A future ID could fail Devon's pattern or overflow his column while still being valid.

Devon should store the value as a plain string without assuming its shape, and pass it unchanged in the path:

```
https://api.anthropic.com/v1/skills/$SKILL_ID
```